`ofString()` on `BetaToolResultBlockParam.Content` converts text into the type that a tool lambda returns in the Claude API's Java SDK, where the beta tool runner executes tools for Claude. A bare string is not the return type. The wrapped text may be JSON produced by an object the lambda captures, such as a database client, an API wrapper or the `weatherService` below. `GetWeather` is an input class with `location` and `unit` fields.

```java
static class WeatherService {
    String currentWeather(String location, String unit) {
        return "{\"temperature\": \"20°C\", \"condition\": \"Sunny\"}";
    }
}

// inside main
WeatherService weatherService = new WeatherService();
BetaRunnableTool getWeather = BetaRunnableTool.of(
    GetWeather.class,
    input -> BetaToolResultBlockParam.Content.ofString(
        weatherService.currentWeather(input.location, input.unit)));
```